Claude Academy's example of verifying statistics from raw data in Claude.ai shows how Claude summarizes its results. The summary first counts the claims checked, 31 in that example, and sorts them into three groups: 22 verified correctly, 3 minor discrepancies and 6 requiring attention. It then walks through the critical issues and explains why each matters, for instance noting that exact p-values matter for meta-analyses and for understanding effect strength.